A startup scientist with limited GPU time considers running just one of three prediction programs and wants to know how high irrelevant proteins score on each.

Binder Gauntlet's back-test against PD-L1, in `backtests.md` of Anthropic's anthropics/life-sciences repository, gives the numbers. On "all three", the mean ipSAE interface confidence of fast ESMFold2, full ESMFold2 and Protenix, the eleven presumed non-binders stayed low. The highest were Top7 at 0.24, the anti-EGFR adnectin at 0.22, the anti-HER2 DARPin H10-2-G at 0.16 and the single-chain Fv brolucizumab at 0.15; the rest were at 0.06 or below. Protenix on its own gave the highest negative values: 0.44 for Top7, 0.42 for brolucizumab and 0.33 for the adnectin. The page concludes that the clean separation belongs to the three-program mean, not to any single program.